Permission-aware answers delivered inside Claude, with no need to analyze raw transcripts or chain tools together, are what Anthropic says one Claude Marketplace listing gives teams. The answers draw on four kinds of material: the latest meeting summaries, work conversations, documents and connected third-party sources. This product from Zoom, announced on November 4, 2026, is Zoom Agentic Search.